**Q: I've used Claude Code for a good while, and isolated config snippets don't teach me much anymore. Does anthropics/claude-code-playground have anything that shows a person's whole setup, with the pieces working together?**

Look in `claude-code/workflows/`. That subdirectory holds end-to-end personal Claude Code setups that combine hooks, `CLAUDE.md` files and `settings.json` settings. The individual pieces have their own folders alongside it: `claude-code/hooks/` for hook examples, `claude-code/claude-md/` for real `CLAUDE.md` files with commentary, and `claude-code/settings/` for `settings.json` examples. The workflows come from people on the Anthropic DevRel team, and the `claude-code/` README describes them, like every entry in that directory, as personal setups shared as-is, not recommendations. They come with no support and no guarantee that they still work.